**How do I make my Managed Agents agent ask before it fetches a web page? I'm configuring it in Terraform.**

Use the `permission_policy` block for the web_fetch tool. In the Anthropic Terraform provider's `anthropic_beta_agent` resource, which defines a Claude Managed Agents agent, it lives at `tools.agent_toolset_20260401.configs.web_fetch.permission_policy`. It controls whether web_fetch tool calls are auto-approved or require confirmation.

The block has three optional attributes: `always_allow`, `always_ask` and `auto`. The schema lists no nested fields for any of them, so each is written as an empty object. Inside the `web_fetch` config, the `always_ask` option looks like this:

```terraform
permission_policy = { always_ask = {} }
```

The provider is in public beta, so breaking changes may require updates to your configuration.